A software architect has no interest in stocks, but she wants to study how to split a long job among many agents, gather the results, and walk away from her computer while it runs. Anthropic's Research Desk workshop, in the anthropics/cwc-workshops repository, uses SEC filings to teach that design on Claude Managed Agents.

Its README states the point of the exercise as "the fan-out/fan-in shape of long-running agent systems — many sessions, one durable body of knowledge — orchestrated by a long-lived server that holds the credential." Fan-out means one filing analyst session is started per ticker. Fan-in means the analysts write what they learned into a shared memory store, and a ranked report returns to the chat. The app's own server runs the fan-out, and the README says it "keeps running with your laptop lid closed."